**Q: Building a RAG system around Claude. What are the main parts?**

Retrieval Augmented Generation (RAG) has three key components:

1. **Document preprocessing and chunking.** Documents are broken into smaller pieces, called chunks, ahead of time.
2. **A search mechanism.** When a user asks a question, this component finds the chunks that are relevant to it.
3. **Intelligent selection.** The application decides which chunks to include in the prompt to Claude.

With a financial report, the first component splits the report into sections such as "Risk Factors" and "Market Data". The second finds "Risk Factors" when a user asks what risks the company faces. The third determines what goes into the prompt, which matters because the included chunks might otherwise lack context that Claude needs.